**Briefing: AI appetite and AI readiness in life sciences**

Anthropic's Enterprise AI Transformation Guide for Life Sciences opens with an account of an industry that is already adopting AI. According to the guide, life sciences organizations are putting frontier AI into the hands of their scientists and regulatory teams, and the early movers are seeing real gains in how quickly they can work.

**What companies planned.** The guide cites Deloitte's 2026 State of AI in the Life Sciences and Healthcare Industry report as evidence of demand. Deloitte found that 72 percent of healthcare and life sciences companies planned to deploy agentic AI in the next two years.

**How prepared they felt.** The same report recorded much lower figures for readiness. Only 34 percent of companies felt highly prepared to adopt agentic AI. Just 28 percent felt ready to handle the risk and governance that come with it. Both figures describe how companies felt about their own preparedness.

**Anthropic's reading of the gap.** The guide calls the distance between these numbers "no surprise." The first reason it gives is the level of the stakes, which it describes as higher in life sciences than almost anywhere else. Two things, in Anthropic's account, depend on getting it right: patient safety and scientific integrity.

Attribution differs across these points. The three percentages are Deloitte's findings, while the statement about early movers and the explanation based on stakes are Anthropic's own claims.